**Q: I've got a background job that finally finished after Claude called `wait`. I'm a bit lost on what goes in the next request. Do I put the job's output in the reply to the `wait` call, or somewhere else?**

The output goes in a separate result. In the Claude beta Messages API, the request that follows a call to the wait tool (`BetaWaitTool20261101`) answers the `wait` call with a `tool_result` of its own. Each ready result is then sent as a `tool_result` carrying the `tool_use_id` of the call that it belongs to, meaning the call that started your job. If two running calls have both finished, the request holds three `tool_result` blocks: one for the `wait` call and one for each finished call.